Two friends are making a chess game that runs inside a video call, and every move on one board must show up on the other player's board. They wonder whether the video toolkit can carry that data or whether they must look elsewhere. The Zoom Video SDK has a command channel, a feature that enables custom data exchange between participants. The Windows example in the Zoom plugin, part of Anthropic's knowledge-work-plugins repository, lists four use cases for it: application-specific signaling, game state synchronization, custom control messages and real-time collaboration data. Their chess moves fall under game state synchronization. One player's app sends each move as a command, and the other player's app receives it and updates the board. The same example notes that delivery is best effort rather than guaranteed, so the friends should keep that in mind when designing the game.